# Post-incident review: a catalog job fails twice after a model swap

**Background.** A nightly Python job writes short product blurbs through the Messages API. On Claude Opus 5 it sent `thinking={"type": "disabled"}` to keep token use down. An engineer changed the model ID to `claude-opus-5-6` and left everything else alone.

**First failure.** Every call came back with a 400 error:

```text
"thinking.type.disabled" is not supported for this model. Use "thinking.type.adaptive" and to minimize thinking, set "output_config.effort" to "low".
```

Claude Opus 5.6 cannot have thinking switched off. Code arriving from Claude Opus 5, 4.8, 4.7, 4.6, 4.5, 4.1 or Claude Sonnet 5 meets this message when it still sends the `disabled` type. The team removed the field and moved its token saving to the effort level:

```python
response = client.messages.create(
    model="claude-opus-5-6",
    max_tokens=16000,
    output_config={"effort": "low"},
    messages=[{"role": "user", "content": "..."}],
)
```

**Second failure.** Requests now succeeded, but the step that saved each blurb assumed that the first item of `response.content` held the text. Claude Opus 5.6 can place `thinking` blocks ahead of the text, so position is unreliable. The step was rewritten to filter on block type:

```python
for block in response.content:
    if block.type == "text":
        print(block.text)
```

**Follow-up.** During the repair, a second script was found that had been pasted from an example in the Claude Opus 5.6 migration guide and still carried `max_tokens=4096`. Those examples set low output limits, and the value is meant to be revisited when the code is copied, so the owner of that script was asked to choose a limit suited to its own output.